Older events pass, the newest one fails: that is the pattern a wedding-planning app's developer sees when asking for proof that each Anthropic access event sits in the signed record. The failing call is `GET /inclusion` on the Access Transparency transparency log (beta, under `https://api.anthropic.com/v1/compliance/transparency_log/`), and the status is `404`.

An inclusion proof shows an event at its position under a checkpoint, the signed statement that commits to the log's contents. For a newly served event, the proof becomes available only when a checkpoint covering that position has been published. Asking sooner returns `404`. The covering checkpoint normally arrives very shortly after the event appears on the Activity Feed, so the fix is to wait a short delay and request the proof again. Treat the event as committed to the log only after inclusion verifies.